# Deciding whether a Claude Code plugin needs a marketplace

Claude Code offers several ways to get a plugin to the people who will use it, and the audience determines which one fits.

| Who will use the plugin | What to do |
|---|---|
| Only you | Load it with `--plugin-dir`, or save it in your skills directory |
| A few people, one plugin | Send them the plugin's directory or a `.zip` of it |
| Everyone | Submit it to Anthropic's directory |
| A group you choose, with ongoing updates | Create your own marketplace |

The first three rows need no marketplace of your own. The fourth describes a team or an organization whose members should install your plugins and go on receiving your updates from a catalog that you control.

A plugin marketplace is a directory or repository that holds a file at `.claude-plugin/marketplace.json`. That file names your plugins and says where each one is fetched from. To distribute it, you push the directory to a git host. Any person with access can then register the marketplace in Claude Code with a single command and install plugins out of it.

Three properties matter when you weigh this option for a group:

- **Visibility.** The repository does not have to be public. A private one works.
- **Size.** The catalog can list as many plugins as you want, so one marketplace can serve a growing collection.
- **Enforcement.** An administrator can require the marketplace on every machine.

Consider two cases. A developer who wrote one plugin and wants two colleagues to try it can send a `.zip` and stop there. A platform group that maintains six plugins for the whole engineering organization, and expects to keep revising them, fits the marketplace case.